**Reasoning still appears on Amazon Bedrock**

A platform engineer named Hana runs Claude Code through her company's Amazon Bedrock account. She switched thinking off, but when she presses `Ctrl+O` for verbose mode, gray italic reasoning text is still there. She wonders whether her setting failed to save.

The setting may be fine. When Claude Code connects through third-party providers such as Amazon Bedrock and Microsoft Foundry, a model that uses adaptive reasoning may keep thinking even though thinking is turned off. Adaptive reasoning makes thinking optional on each step, so routine prompts get faster replies and harder steps get deeper thought.

On these providers, the way to cut thinking down is to lower the effort level. Hana runs `/effort` in Claude Code and selects a lower level. That reduces how much the model thinks, which is the available control there.